Two settings seemed unreliable to the developer of a Go pharmacy-shelf restocking planner: the extra headers and the webhook signing secret defined in the server's environment took effect on some machines and not on others. As a workaround, the program reads the variables itself and wires them into the Claude client.

The Go SDK v1 read `ANTHROPIC_CUSTOM_HEADERS` and `ANTHROPIC_WEBHOOK_SIGNING_KEY` only when neither the environment nor a profile on disk held a credential. A machine with `ANTHROPIC_API_KEY` exported therefore skipped them.

In the Go SDK v2 (Claude API version `2026-10-21`), both variables apply to every client that `anthropic.NewClient` builds, including one given its credential in code:

```go
client := anthropic.NewClient(option.WithAPIKey(apiKey))
```

The manual wiring can be deleted after the upgrade. Review each deployment for old values of the two variables first, because settings that v1 skipped now take effect.